**Q: EV/Revenue, EV/EBITDA or EV/EBIT: which one when?**

All three are enterprise value (EV) multiples used in trading comps, and the initiating-coverage skill's valuation reference in Anthropic's anthropics/financial-services repository gives each a different use.

- **EV/Revenue** suits early-stage, high-growth or unprofitable companies, such as tech or pre-profit biotech.
- **EV/EBITDA** is the most common. It fits capital-intensive industries, with manufacturing and telecom as the examples.
- **EV/EBIT** is useful when depreciation and amortization (D&A) vary significantly.

By that guidance, a biotech company with no profit yet points toward EV/Revenue, while a telecom operator points toward EV/EBITDA.